**Choosing the cloud account for an EFS bucket**

*Three candidates: a brand-new account, our busy data account with lots of buckets, or one that a sister company's Anthropic org used for the same feature. Which?*

The new one fits Anthropic's recommendation. For customer-owned storage on Amazon S3, where Enterprise Frontier Safeguards (EFS, beta) keeps a workspace's Sealed Safety Data in your bucket, the recommended home is a dedicated cloud account meeting two conditions: it holds only this bucket, and no other Anthropic organization has used it for customer-owned storage.

Your data account misses the first condition, though using an account that holds other buckets is possible. The sister company's account misses the second condition, so it falls outside the recommendation.